**Setup tokens and Connect tokens on an archived MCP tunnel**

**Setup tokens** and **Connect tokens** are the two lists an Owner clears after archiving a compromised MCP tunnel in Claude Enterprise, because archiving doesn't revoke tokens. On the **Tunnels** page, set **Status** to **All**, open the archived tunnel, and revoke each token in both lists. Tell the engineer who runs the tunnel stack if a revoke fails. A tunnel whose banner said "This is a beta tunnel" skips this step.